**Metadata versus content: four resource types in the Compliance API compared**

Anthropic's Compliance API separates a resource's metadata from its content for four kinds of resource. Three of them follow one pattern, and project documents reverse it.

| Resource | Metadata | Content |
|---|---|---|
| File referenced in chat messages | `GET /v1/compliance/apps/chats/files/{claude_file_id}` | Same path plus `/content` |
| File that the assistant created via tool use | `GET /v1/compliance/apps/chats/generated-files/{claude_gen_file_id}` | Same path plus `/content` |
| Artifact version | `GET /v1/compliance/apps/artifacts/{artifact_version_id}` | Same path plus `/content` |
| Project document | `GET /v1/compliance/apps/projects/documents/{document_id}/metadata` | `GET /v1/compliance/apps/projects/documents/{document_id}` |

For chat files, generated files and artifact versions, the bare path returns metadata and the `/content` suffix downloads the content. A chat file's metadata request does not download the file, and its `/content` sibling delivers the bytes. A Claude-generated file's `/content` endpoint likewise downloads binary content. An artifact version's metadata comes without the content body, and its `/content` endpoint downloads that version's content for compliance purposes.

Project documents work the other way around. The bare path is the one that gets the document's content and detailed information, and the `/metadata` suffix is what leaves the content body out.

Deletion also reads differently. `DELETE /v1/compliance/apps/chats/files/{claude_file_id}` permanently removes a chat file and cannot be undone, while `DELETE /v1/compliance/apps/projects/documents/{document_id}` deletes a project document for compliance purposes.